While reading through Anthropic's fraud-review agent example, a search engineer asks which part turns text into vectors and reorders results, and whether the example is tied to a single supplier for that work.

The relevant file is `embeddings.py` in the `mongodb_on_cma` package of the claude-cookbooks repository. This package is the setup boilerplate for the "Fraud Review Agent with MongoDB Atlas and Claude Managed Agents" cookbook. The module is an embedding and rerank client, and it works as an adapter: it fits the MongoDB Atlas AI endpoint to the `voyageai` interface. The package's README gives the purpose as making the cookbook provider-agnostic. To see how the Atlas endpoint is matched to that interface, he reads `embeddings.py`. The retrieval pipeline builders are elsewhere, defined inline in the cookbook's notebook.